**`::fromEnvironment()` and `::withCredentials()` across platform clients**

`::fromEnvironment()` and `::withCredentials()` are static constructors on some platform clients of the Anthropic PHP SDK. Which one to use depends on the class:

| Class | Platform | Constructor to use |
|---|---|---|
| `Anthropic\Vertex\Client` | Claude Models on Google Cloud (Google managed) | `::fromEnvironment()` |
| `Anthropic\Foundry\Client` | Microsoft Foundry | `::withCredentials()` |
| `Anthropic\Bedrock\Client` | Amazon Bedrock (`bedrock-runtime`) | either one |